"Have Claude look up last night's scores, open the match report, and calculate the averages itself." That line appears in the design for a fantasy-football newsletter whose Claude calls go to Amazon Bedrock's `bedrock-runtime` endpoint.

The design leans on server-side tools, and this endpoint does not support them. Web search, web fetch, code execution and the advisor tool are all unavailable on `bedrock-runtime`. Three pieces of agent infrastructure are missing too: Agent Skills, the MCP connector and programmatic tool calling.

Tool use itself is supported, including the Bash, Computer use, Memory and Text editor tools. The developer can therefore fetch scores and reports in the newsletter's own code, run the arithmetic there, and give Claude the results in a Messages API request or through tool use.